# From flagged message to cause: the identifiers to follow

Investigating a Safety Case under Enterprise Frontier Safeguards (beta) means tracing a message that Anthropic's automated safety monitoring flagged back to its origin. Each Safety Case lists message IDs and where to find each message's Transcript. The trail from there depends on how the message was produced.

## Messages API traffic

Two identifiers connect a message to a person:

* **The response `id` (`msg_...`).** Anthropic recommends logging it together with your own user ID. Requests sent before the logging existed aren't covered, which is why an early start often makes sense.
* **`metadata.user_id`.** Give it an opaque ID on the request and that value appears in the Transcript.

## Claude Managed Agents traffic

Here the Transcript carries a session ID where the prompt and response would otherwise be. Obtain it from the Transcript file, or read the message through the Safety Cases API (beta, select platforms). The ID then leads to the session's activity:

1. Use a Developer API key that can view sessions in the workspace of the Safety Case.
2. List the events of the session.
3. For a session with threads, list every thread's events as well.

Searching those events for the exact flagged content can come up empty, because they don't capture all of Claude's input and output. Base the finding on a review of the session as a whole.